**The trash can icon and "Revoke invitation?" modal in the Claude Console**

The trash can icon beside a pending member revokes that person's invitation to a Claude Console organization. On the Members page (platform.claude.com/settings/members), it appears to the right of the listed user. An organization Admin finds the member marked "Pending," the badge for newly invited users, and clicks the icon. The "Revoke invitation?" modal then asks for confirmation, which the Admin gives by clicking "Revoke."